Last week a corporate trainer had a task build an interactive quiz page. Today she wants two questions changed and a short presentation to go with it, and she is about to describe the whole quiz again from scratch in a new conversation.

Chat in Claude Desktop on third-party (3P) can handle both requests. Claude can make live artifacts, which are interactive pages like her quiz. In Claude Desktop 20.3155.0 or later, Claude can also list, read and change the live artifacts, designs and slide decks that other chats and tasks made on the device. On that version she asks Claude to find the quiz and edit the two questions.

The presentation has its own condition. Claude makes designs and slide decks only where Design and Slides is turned on, so her administrator needs to have enabled it.